**Creating and modifying 3D models in conversation with Claude**

Making a new 3D model, or changing an existing one, can happen in a conversation with Claude for users who hold a Fusion subscription. That subscription is the requirement Anthropic states for the capability. The link that provides it is the Autodesk Fusion connector, one of the creative-tool connectors introduced in the Claude changelog to connect Claude with software that people already make things in.